**Q: The third-party inference window in Claude Desktop has a whole list of sections down the left side. Which one do I start with, and must I complete them all?**

Start with **Connection**. After that, work down through the sections that your deployment needs, which means you don't have to fill in the ones it doesn't use.

The sidebar of Claude Desktop's in-app configuration window groups settings the same way the configuration reference does, so a group you see in the window matches the grouping in the reference when you look up a setting. While you work, the window validates values as you enter them and shows exactly which fields your inference provider requires.